**`apr_` and `capp_` prefixes in Claude Tag Bundle Domains**

`apr_` begins the identifier of a Bundle Domain, the network rule that allows or blocks requests for a Claude Tag Bundle. `capp_` begins the identifier of the Bundle itself. Both appear in the response of Create Bundle Domain, a beta Claude API endpoint: the new rule's identifier is in `id`, and its Bundle's identifier is in `bundle_id`.

```json
"id": "apr_01SvpyRQK3nN6eH9uhRA7n1q",
"bundle_id": "capp_011CZkZjLP1cWxj5EtMmdgbq"
```